**Spending less on thinking for simple Claude Code tasks**

When a task is simple, Claude Code's extended thinking, which is on by default, can be dialed back to save money. There are two routes. One disables thinking altogether in `/config`, and it is available only where the model and provider permit it. The other lowers the effort level, which you can do either inside `/model` or with the `/effort` command.